**`sources` in a Get Slack Channel response**

`sources` is the part of the beta Claude Tag API's Get Slack Channel response that names, for each value in `settings`, the settings level it comes from.

```
GET /v1/organizations/claude_tag/slack_channels/{id}
```

It does this whether or not the request passes `include_inherited`. A caller should therefore read a value's source to decide whether the channel stores it or inherits it. Checking whether the value is null is not the way to make that distinction.